An intern at a travel agency, Ravi, wrote a loop that keeps running tools for as long as the model asks for them. His reviewer asks what stops a single question from going around indefinitely, and also notices that the bot has no standing instructions at all.

The TypeScript version of the Model Context Protocol (MCP) "Build an MCP client" tutorial, which uses `claude-haiku-5-5`, covers both points with two constants in `index.ts`:

```typescript
const MAX_TOOL_TURNS = 10;
const SYSTEM_PROMPT =
  "You are a helpful assistant. Use the available tools when they help answer the question.";
```

`MAX_TOOL_TURNS` is the cap on rounds of tool calls for one query, and the tutorial sets it to 10. `SYSTEM_PROMPT` holds the system prompt, the standing instruction given to the model, and it says to use the available tools when they help answer the question. Ravi adds both constants and bounds his loop with the first.